With her agent defined and its environment set up, a developer of a pottery-studio class scheduler is ready to start the first run. Her draft spells the environment argument `environmentId:`, and she wonders what else belongs in the call.

A run in Claude Managed Agents is a session, started in the PHP SDK with `$client->beta->sessions->create()` under the `beta` namespace. Besides `agent:`, the minimal call passes three named arguments. `environmentID:` takes the ID of the existing environment and is spelled with a capital `ID`, so the draft needs correcting. `asyncTools:` is given `['type' => 'enabled']`, and `title:` is a string such as 'Quickstart session'.

```php
$session = $client->beta->sessions->create(
    agent: ['type' => 'agent', 'id' => $agent->id, 'version' => $agent->version],
    environmentID: $environment->id,
    asyncTools: ['type' => 'enabled'],
    title: 'Quickstart session',
);
echo "Session ID: {$session->id}\n";
```